**How to audit an agent's permissions on Amazon Bedrock**

A permission policy determines whether an agent's tool call runs on its own or waits for approval. These steps show what an agent in Claude Managed Agents on Amazon Bedrock (beta) can do without asking.

**Step 1: Read the policy that each toolset received.** The response to a create or update request reports it in the toolset's `default_config.permission_policy`. Java and PHP spell this `defaultConfig.permissionPolicy`, and C# and Go spell it `DefaultConfig.PermissionPolicy`. Include agents made in the Amazon Bedrock console. The console applies values of its own, so read those agents back as well.

**Step 2: Look for the memory toolset.** On Amazon Bedrock a memory store isn't mounted as a directory. An agent uses memory when `memory_toolset_20261030` is among its tools. With no policy set, this toolset gets `always_allow`, which means the agent can write memories and delete them with no approval step.

**Step 3: Check MCP toolsets for `auto`.** Under `auto`, a call may run unapproved, wait, or be denied. MCP tools come from an AgentCore Gateway, and the toolset's policy also applies to tools that the gateway adds later. An audit of today's tool list is incomplete for that reason: future tools under `auto` can run without your approval.

**Step 4: Check the custom tools.** If none of them has a `permission_policy`, the `agent.custom_tool_use` events arrive with no `evaluated_permission` field. Set a policy on at least one custom tool to get the field.

**Step 5: Tighten where needed.** To require a person's approval, set `{"type": "always_ask"}` on the toolset's default and on each `configs` entry that names another policy.